`client.organization.telemetry_destinations.create` in the Anthropic Python SDK adds an OpenTelemetry destination, which tells the Claude API where to send spans. The call needs admin credentials, and it returns an object whose `id` identifies the destination.

```python
client = anthropic.Anthropic()

destination = client.organization.telemetry_destinations.create(
    endpoint_url="https://gateway.example.com/otlp",
    headers={"authorization": "Bearer YOUR_OBSERVABILITY_API_KEY"},
    traces={"content_mode": "metadata_only"},
    workspaces={"type": "all"},
)

print(destination.id)
```

The telemetry destinations API has further methods that list, test, change, or delete destinations, and that add or remove a single workspace.